Access, API key, allowlist, and token are the four points to review before moving an older tunnel in Claude Enterprise to a current release. Spelled out, they are the organization's access to MCP tunnels, any Tunnels API key used during installation, the IP allowlist, and any Beta token. This checklist applies to a research preview MCP tunnel in claude.ai, which keeps working in the meantime.